To let Claude Tag reply in one Slack channel with guests while the rest of the workspace stays closed, change **How should Claude work in channels with guests** on that channel's page. A value chosen at the workspace level would reach every guest channel the workspace scope covers. Channels left without a value borrow one from their workspace or the **Slack** page, a state displayed as **Inherit**.